**Additive permissions**

Additive permissions are how multiple custom roles combine on Claude Enterprise plans. A member who belongs to several groups with different custom roles gets the union of all permissions from all of those roles. If any role grants a feature, the member has it, so one role can't remove a permission granted by another. Mobile app restrictions work differently: if any of a member's custom roles restricts the Claude Mobile apps, that restriction applies.